**Q: I run the same polling code two ways: as a long-lived service and as a one-off cleanup script. Which setting tells them apart?**

`drain` does. The work poller for a self-hosted Claude Managed Agents environment (beta) polls the work queue and gives your code each claimed session, and its `drain` option decides what happens when the queue has nothing left. With draining on, the poller stops polling once the queue is empty, which suits the cleanup script. With it off, the poller waits for new work, which suits the service.

The option is `drain` on Python's `work.poller()` and TypeScript's `new WorkPoller()`, and `Drain` on Go's `environments.NewWorkPoller()`. It is separate from `block_ms` (TypeScript: `blockMs`; Go: `BlockMs`), which only sets how long one individual poll waits.